Months ago, a security tooling developer exported a variable in his shell profile to choose the model behind Claude Code's auto mode classifier. Since his organization limited its permitted models, the variable seems to do nothing, and he has been hunting for a typo.

The variable is `CLAUDE_CODE_AUTO_MODE_MODEL`, and the cause is the `availableModels` allowlist that administrators set in managed or policy settings. When the allowlist blocks the model named in `CLAUDE_CODE_AUTO_MODE_MODEL`, Claude Code ignores the variable. It then picks the model for its auto mode classifier requests as if the variable had never been set. To get past the block, he can change the value to a model that the list permits, or ask an administrator to add his chosen model to `availableModels`.